**When do I actually need to pause GKE auto-upgrades for a self-hosted Claude Managed Agents cluster?**

Two situations call for a hold. The first is installing release 0.16.0: keep the cluster on GKE 1.35 and hold automatic upgrades, because GKE can't move a cluster back to an earlier minor version once it has gone forward.

The second is a new install of the latest release on a cluster that is still older than 1.36.3-gke.1767000. The install then uses the `v1alpha1` API of the Agent Sandbox add-on, and an automatic upgrade can break the sandboxes. Hold upgrades, install, and then migrate your sandboxes before the hold ends.